Additional artifacts can be created in the same Claude conversation that produced the first one. After Claude makes a doc, for instance, the user can ask: "Build a tracker from this doc with checkboxes for each priority. Make sure the check marks update and save so the whole team sees the same list, even after closing." Claude then builds the tracker as a new artifact. What a user can make depends on their plan.